What is the least that a developer must record before hill-climbing a Claude-powered app on an eval, round after round? The required record is the split of eval cases into a train group, whose transcripts are read while iterating, and a test group, whose change from the starting score is the final result. Those two lists of ids are `train_ids` and `test_ids`. They live in `_state.json`, the combined loop-state and report-configuration file, where `reps`, `goal`, `prices` and every other field can be left out.